After a laptop upgrade, Marcus, a freelance translator, considered cancelling the app where he keeps his passwords. Claude already held the sign-in details for two client portals, so he figured he could put everything there and look passwords up when he forgot them.

That plan doesn't fit how saved logins work in Claude. The feature, in beta and rolling out gradually on Pro, Max, and Ultra plans in the US, is intended for the websites that Marcus wants Claude itself to use. It isn't a substitute for a password manager. Once a password is saved, Marcus has no way to view it and no way to export it, so he couldn't read back a forgotten password or move the set elsewhere. He should keep his password manager for his own sign-ins and give Claude only the portals it works in.